A scheduled task makes the Claude Cowork message sweep repeat on its own. The user either opens Scheduled in the sidebar or asks Claude to set one up, for example:

```
Set up a scheduled task: run /message-sweep every weekday at 8:00am against Slack, Teams, and Gmail, and post the topic-grouped sweep with drafts to me as a Slack DM.
```

Here `/message-sweep` is a skill that the user saved earlier from their own sweep of unread messages. Each run works against the user's live connectors.